**Minimum config for the MCP tunnel proxy?**

*New to MCP tunnels on Claude Platform (research preview). Which proxy settings must I fill in, and what can I skip?*

Four fields are required in the MCP tunnel proxy configuration:

- `listen_addr`: the address and port the proxy listens on.
- `tls.cert_file`: path to the server's TLS certificate.
- `tls.key_file`: path to the matching private key.
- `routes`: the map from subdomain or full hostname to upstream URL.

If your `routes` keys are bare subdomains, `tunnel_domain` becomes required too.

Two settings you can leave alone at first are `log_level` and `shutdown_timeout`. Logging accepts `debug`, `info`, `warn` or `error` and uses `info` by default. The shutdown timeout controls how long a graceful shutdown waits for in-flight requests, and it defaults to `30s`.